User activity data in the Claude Enterprise Analytics API consists of daily metrics for each user in a Claude Enterprise organization. It spans these products:

* Chat: conversations, messages, projects, files and artifacts.
* Claude Code: sessions, commits, pull requests, lines of code and tool actions.
* Chat and Cowork unified: chat activity and Cowork sessions.

Other Claude products are covered too.